`issuer_url` and `name` are the two required body parameters of the Claude API's beta Create Federation Issuer endpoint, `POST /v1/organizations/federation_issuers`. Both are strings. `issuer_url` holds the `iss` claim value that incoming JSON Web Tokens (JWTs) are matched against, and it has a minimum length of 1. The body parameters `check_jti`, `jwks` and `max_jwt_lifetime_seconds` are optional, and so are the `anthropic-version` and `anthropic-beta` headers.

```json
{
  "issuer_url": "https://token.actions.githubusercontent.com",
  "name": "github-actions"
}
```